**Q: I uploaded a CSV for my Claude Managed Agents session and expected the agent to edit it in place. Is that how attached files work? Same for repos?**

Seeded files are read-only. In Claude Managed Agents you upload a file through the Files API, then attach it as a resource:

```
{type: "file", file_id, mount_path}
```

The agent can read it but not modify it.

Repositories use a separate resource, `github_repository`, which puts the repo on disk. It takes a URL plus an optional `mount_path` and `checkout`, and its `authorization_token` is supplied at session setup. The agent can edit in that mount and push a branch with `bash`. The mount is filesystem-only, though, so opening a pull request also requires the GitHub MCP server and its `create_pull_request` tool.